**Sponsor and site compared: duties for records and deviations**

The protocol template in Anthropic's clinical-trial-protocol skill (FDA-Clinical-Protocol-Template.md, anthropics/healthcare repository) divides work between the sponsor and the study site in trials under an Investigational New Drug (IND) or Investigational Device Exemption (IDE) application. Its instructions tell authors what to cover, and its example text is a guide to customize.

| Topic | Sponsor | Site and site investigator |
|---|---|---|
| Destroying records | Under an IND/IDE, its agreement is needed; the example requires its written consent, if applicable | No destruction without that agreement or consent |
| End of retention | Informs the investigator when documents no longer need to be kept (example) | Investigator receives that notice |
| Protocol deviations | Can be the named recipient of reports, as the alternative to the Data Coordinating Center (example) | Investigator identifies and reports them; the site develops corrective actions and implements them promptly (example) |

On destruction, the protocol should say whether permission is required and from whom, and pharmaceutical companies supplying unapproved products should be consulted.

A deviation, in the example's definition, is any noncompliance with the protocol, International Conference on Harmonisation Good Clinical Practice (ICH GCP) or Manual of Procedures (MOP) requirements, and it may come from the participant, the investigator or site staff. The site investigator applies continuous vigilance and reports within a number of working days, left for the author to fill in, counted from identification of the deviation or from the scheduled protocol-required activity. All deviations must be addressed in study source documents and also reported to the Program Official of the NIH Institute or Center. Knowing and following the requirements of the reviewing Institutional Review Board (IRB) falls to the site investigator, and deviations must go to that IRB per its policies. The MOP holds further handling details.